**Claude Sonnet 5.6 gave me a time estimate for a migration that doesn't match how long my engineers would take. How do I get one for people?**

Ask for a timeline outright, and say who will do the work. The API adds a note to the system prompt that gives Claude Sonnet 5.6 its approximate writing speed, and the model bases rough time estimates on that speed. When you hand it a task, the estimate usually assumes that the model itself is the one doing it.

Plans from Claude Sonnet 5.6 might also omit timelines and waiting periods, such as those in a rollout. A prompt like this addresses both gaps:

```text
Give me a timeline for this migration. Two engineers on my team will do the work. Include waiting periods for the rollout.
```